On Friday you archive an agent, and on Saturday you load Thursday's database backup into self-hosted Claude Managed Agents. The agent is back as it was on Thursday, so you must archive it once more through the restored server. Later edits to environments, vault credentials, sessions and other agents are reverted in the same way. Reapplying them is the restore step called "Redo later changes", which runs while the server is up and the sandboxes are still off.